Repeated review failures usually signal that a codebase's dependencies can't be discovered statically, and how to respond to that is a call for the person running the migration, not another change to the script. Three failed rounds trigger the handoff, and one kind of miss that keeps coming back can trigger it earlier. Claude then presents the actual misses. This stopping rule is part of `prompts/01-dependency-map.md` in the Claude Code Migration Kit.